A team behind a recipe-planning chatbot saves conversations in a database and assumes Claude's saved reasoning can be replayed anywhere: under a new prompt, on another model, or from a different account.

On Claude models with preserved thinking, such as Claude Haiku 5.5, that assumption fails. Preserved thinking determines which returned thinking blocks the model can use, and each block is tied to three things.

1. **What came before it:** `system`, `tools` and every earlier message. A change makes the block fail the prefix check, and the request can get a 400 error.
2. **The model:** a model reads only some other models' thinking blocks.
3. **The account:** this applies to blocks from some models, Claude Haiku 5.5 among them.

For replays through the Claude API, the team should only add to the stored conversation, look up whether the target model reads the blocks, and note which account produced them.